**Q: We connect Claude Desktop through the Claude apps gateway with the Anthropic API behind it. Web Search has vanished from the Claude tab. I thought that provider supported it?**

It does, so check your gateway policies. With the Claude apps gateway, Web Search depends on both the upstream provider and the gateway's settings. When the upstream is the Anthropic API, Google Cloud's Agent Platform, or Microsoft Foundry, Web Search works, with one exception: a gateway policy that holds settings under `code`. A policy like that switches Web Search off in the Claude tab as well as the Code tab. Look for a `code` key in the gateway's policies.